A cost estimate for Claude Models on Google Cloud (Anthropic managed), Anthropic's Claude API billed through Google Cloud Marketplace, needs a factor of 1.1 on requests whose inference is held to the US. Teams that already budget for US-only inference on the Claude API will recognize the number, since both use the identical multiplier. The factor says nothing about base per-token rates, which should not be assumed to equal first-party prices. Requests that incur it are the ones sent with `inference_geo: "us"`.